The main prompt in Claude Code gives keybindings priority over typing. Claude Code matches every key pressed there against the active contexts, which are the areas of the app where a block of bindings applies, such as `Chat`. The key is typed only when no binding takes it. Text fields inside dialogs or panels behave differently: they receive printable keys pressed without Ctrl, Alt or Cmd and skip binding matching for them.